A game studio's developer shipped a bad deploy to the service that vets employees' Claude prompts. It failed long enough that Claude stopped sending it user requests. The deploy has been rolled back, and she wants vetting running again without waiting.

In Inference hooks for Claude Enterprise organizations, that halt is a tripped circuit breaker: after sustained webhook failures attributable to your AI security server (the endpoint that returns allow or deny verdicts), enforcement stops. The manual reset has two steps, in this order:

1. Fix the AI security server.
2. Turn **Enforce verdicts** back on, on the Inference hooks settings page under **Data and privacy** in claude.ai.

Switching **Enforce verdicts** on is what resets the breaker. It requires the `organization:manage` permission, which only the **Owner** and **Primary owner** roles hold, so a developer with the **Admin** role needs an owner to do it.